`capabilities.thinking` is part of the example response for Get a Model (`GET /v1/models/{model_id}`) in the Claude Models API. It holds an overall `supported` flag and a nested `types` object. Inside `types` are four entries, `adaptive`, `between_tools`, `disabled` and `enabled`, and each one has a separate `supported` flag.

```json
"thinking": {
  "supported": true,
  "types": {
    "adaptive": { "supported": true },
    "between_tools": { "supported": true },
    "disabled": { "supported": true },
    "enabled": { "supported": true }
  }
}
```